# Confusion factors as flags

In the `/ip-legal:clearance` skill, part of Anthropic's claude-for-legal repository, the likelihood-of-confusion analysis in a first-pass trademark triage ends in flags, not verdicts. For each factor Claude is told to say what cuts each way and where the uncertainty lies. The skill describes eight factors.

Similarity of the marks covers appearance, sound, meaning and commercial impression, with sight, sound and meaning considered together. Similarity of goods or services does not require identical goods; the question is whether consumers would expect them to come from the same source. Channels of trade concerns where each side actually sells or would sell. Consumer sophistication changes the standard of care, and the skill contrasts an impulse buy at a gas station with a considered enterprise purchase.

Strength of the prior mark is rated fanciful, arbitrary, suggestive, descriptive or generic, together with any evidence of fame, and the skill says a strong prior mark gets wider protection. A mark's status can matter here. Each similar mark is logged as registered, pending, abandoned or cancelled, and although a dead mark is not a bar, it can bear on fame and on a predecessor's rights.

The remaining three factors are intent to trade on goodwill, actual confusion (misdirected inquiries, surveys, reviews, social posts), and likelihood of expansion, also called bridge-the-gap.

Claude may never conclude "not confusingly similar." When uncertain, it writes "Similar marks found — confusion assessment required before adoption" or "Factors cut both ways; attorney judgment required." The statement "no similar marks found in the databases searched" is acceptable only if a real search was run.